**Briefing: Anthropic's guide to building effective AI agents**

Anthropic published a guide on claude.com titled "Building Effective AI Agents: Architecture Patterns and Implementation Frameworks". It is aimed at enterprise AI transformation, and the strategies in it come from two places: Anthropic's customers and Anthropic's own internal teams. The page is at https://claude.com/resources/guides/building-effective-ai-agents and lists a reading time of 63 minutes.

**The guide's argument.** According to the guide, agents offer companies across industries the potential to scale operations in ways that current automation could never deliver. Anthropic names three kinds of work in support of this claim:

- open-ended problem-solving
- dynamic decision-making
- complex multistep processes "where the path forward isn't predetermined"

The claim is worded as potential. It describes what agents could offer a company, and current automation is the point of comparison.

**The guide's contents.** Three subjects are covered. The first is real-world use cases. The second is architecture patterns, meaning ways of structuring an agent system. These range from single agents at one end to multi-agent orchestration, in which several agents are coordinated, at the other. The third is a decision framework, whose purpose is to match the right pattern to a company's use case.

The last two subjects depend on each other. The architecture patterns supply the options, and the decision framework is how the guide helps a reader choose among them for a particular use case.